Prompt caching is listed as eligible under zero data retention (ZDR) on Claude Platform, with the caveat that restrictions apply to Covered Models. Neither the prompts nor Claude's outputs are stored. Two things are held temporarily in memory: KV cache representations and cryptographic hashes. They remain for the cache TTL, which is the entry's lifetime, and are deleted promptly after it expires.